A Python function that searches a knowledge base for Claude needs to return its hits in citable form, each with a source, a title, text and citations enabled. The Anthropic Python SDK has typed helpers for this in `anthropic.types`: `TextBlockParam` holds the text, and `SearchResultBlockParam` holds the whole hit.

```python
from anthropic.types import SearchResultBlockParam, TextBlockParam

def search_knowledge_base(query):
    return [
        SearchResultBlockParam(
            type="search_result",
            source="kb://article-1234",
            title="Troubleshooting Guide",
            content=[TextBlockParam(type="text", text="First check the configuration settings.")],
            citations={"enabled": True},
        )
    ]
```

`ToolResultBlockParam` and `MessageParam`, used when sending the hits back, are imported from that module as well.